A two-person team sells a sheet-music practice coach built on the Claude API. Their infrastructure habit is to hold encryption keys in their own AWS account, and they would like Claude to use one of those keys too. Neither of them wants to hand-edit a policy file.

Customer-managed encryption keys (CMEK) with AWS KMS fit this goal: the organization creates an AWS KMS key, gives Anthropic access to it, and puts it to use in Claude Platform or Claude Enterprise. Claude Code can set the feature up from one typed line:

```text
/claude-api help me configure a customer-managed encryption key with AWS KMS
```

Prerequisites still apply, including CMEK being turned on for the organization. If their Claude Console sidebar shows **Account managed by AWS**, they follow the setup for CMEK on Claude Platform on AWS instead.